The Claude Console provides version control and management for skills used through the Claude API. Anthropic's "The Complete Guide to Building Skills for Claude" lists this among the key capabilities of using skills via the API. The same list states that such skills work with the Claude Agent SDK for building custom agents.